For Slack and email, the company newsletter guide in Anthropic's internal-comms skill (anthropics/skills repository) says what Claude should search for when it has access. In Slack, the target is messages in channels with lots of people that have drawn lots of reactions or lots of responses within the thread. In email, the target is messages from executives that discuss company-wide announcements.